`UnsupportedProtocolVersionError` is one of the recognized modern JSON-RPC errors that a Model Context Protocol (MCP) server can return to the `server/discover` probe on the stdio transport (specification 2026-07-28). It means that the server is modern, using per-request metadata, but does not support the version that the client requested. The client then uses one of the versions in the server's advertised `supported` list. It does not fall back to the legacy `initialize` handshake.